**Q: Never touched Claude Cowork. Where does the Academy course start?**

It starts with a group of lessons called "Meet Claude Cowork", the first part of the Claude Academy course "Introduction to Claude Cowork". That group has four lessons:

- "What is Claude Cowork"
- "Setting up Claude Cowork"
- "What Claude Cowork can do for you"
- "Hand Claude Cowork your first task"

So the opening part explains the product, covers setup, shows what it can do for you, and finishes with giving Claude Cowork a first task. Customization topics such as global instructions, projects, skills and plugins come in the next group, "Make Claude Cowork yours".